**Is there a credential to revoke after provisioning an MCP tunnel?**

After `docker compose run --rm setup` finishes provisioning an MCP tunnel with programmatic access, you have no setup authentication token to revoke. The tokens that the setup component authenticates with run out on their own, after 1 hour by default. That automatic expiry is a property of Workload Identity Federation tokens, the mechanism behind programmatic access in the Docker Compose deployment of MCP tunnels, a research preview feature of Claude Platform.